Priyanka, a game developer, has several helper agents working inside one coding session. One helper wakes another with a message, and the woken one stops to ask her approval. Later she switches the session's model and wonders which model a paused helper will use when it picks up again.

These helpers are subagents, and Claude Code 2.1.327 changed two things about how they resume. A subagent resumed by a sibling's message now follows the session's permission settings. As a result it may ask for permission, or be refused where nobody can answer.

The model question has a separate answer. A subagent launched without a model stays on the model it started on when it is resumed, including after `/model`. So if Priyanka runs `/model` midway through the session, a subagent she launched earlier without naming a model resumes on its original one.